After a news-digest service moved from Claude Opus 4.6 to Claude Opus 4.7, input token counts jumped although the articles looked no longer. The developer suspected a bug in prompt assembly. The likely cause is the tokenizer, which splits text into the tokens that a model processes. Claude 4.7 and later models and Claude Mythos Preview (`claude-mythos-preview`) use a newer tokenizer that produces approximately 30 percent more tokens for the same text than earlier Claude models.

Both Opus versions list $5 per million input tokens, so the same text costs more on Claude Opus 4.7. The 30 percent figure is approximate. For a specific request, the developer should count it with Token counting on the Claude API, using the new model's ID.